To learn what a long Outlook thread decided, which items remain open, and who owes what, a person can ask for a summary that cites individual emails. If a message carries an `.xlsx` or `.docx` file, that attachment can be read inline without being opened. Both capabilities belong to Claude for Outlook, the add-in that is generally available on the Pro, Max, Team, and Enterprise plans.